**Q: Am I right that viewing and removing collaborators on a Zoom clip go through the same path, with only the method changing?**

Correct. In the Zoom Clips API both operations use `/clips/{clipId}/collaborators`:

```http
GET /clips/{clipId}/collaborators
DELETE /clips/{clipId}/collaborators
```

The GET request gets the collaborators of a clip and has the operation ID `GetClipCollaborators`. The DELETE request removes the collaborator from a clip and has the operation ID `DeleteCollaborator`. `{clipId}` stands for the clip's ID in both. One detail matters when searching the Clips reference in the partner-built Zoom plugin for Claude: the two operations are grouped under different tags. The GET operation is listed under Clips, and the DELETE operation is the only entry under Collaborator.